`max_items` is one of three optional arguments of the `anthropic_effective_spend_limits` data source in the Anthropic Terraform provider, which reports organization members' effective spend limits. It is a Number that sets the maximum number of items to fetch. If it is left unset or set to 0, all items are fetched. The other two optional arguments are `period` and `user_ids`, each a List of String.

```hcl
data "anthropic_effective_spend_limits" "first_rows" {
  max_items = 10
}
```